Learners in a flashcard app often type a new question while a lookup is still running. The app's backend saves a round trip by placing that fresh text in the same user message as the lookup's result. Now the team is letting code run by Claude call the vocabulary tool directly.

That change is programmatic tool calling on the Claude API, set in the Go SDK with `AllowedCallers` on a `ToolParam` declared beside `CodeExecutionTool20260120Param`. It rules out the shortcut. When a pending call comes back as a `ToolUseBlock`, the user message of the request that answers it must hold only `tool_result` blocks, so the learner's text cannot ride along. The backend has to hold that text out of this message.

The answering request must also pass the container id, as `anthropic.MessageCreateParamsContainerUnion{OfString: anthropic.String(id)}`, or the API rejects it.